Hana teaches an evening programming course in Osaka and could not travel to the United States in May 2026. Some of her students build projects on Claude, and she wonders whether she missed Anthropic's event for developers entirely or can still see what was presented there.

She can still watch it. Code w/ Claude 2026 San Francisco, Anthropic's developer conference, was recorded and is ready to replay. It featured keynotes, demos and conversations with the teams behind Claude. Among the recorded sessions is "The capability curve," a thirty-minute talk that Alex Albert of Anthropic gave on May 6, 2026, about where frontier model capability is heading and what that means for developers building on Claude. To see it, Hana can open https://claude.com/code-with-claude/session/sf-the-capability-curve and choose "Watch recording."